**Seven access grant names in Claude API External Storage failures**

Seven names identify the parts of an access grant that a failed verification check can concern in the Claude API's External Storage beta, which covers buckets registered from an organization's own cloud account. They are `read`, `ingest`, `verify`, `maintenance`, `media_erasure`, `transcripts` and `transcripts_verify`. The value can also be `null`, and the set may gain further names. Each of these values belongs to the `role` field of the `BetaExternalStorageFailedCheck` object.